**Which citations to check first in a vendor review memo**

The citations most likely to be fabricated, and so the first to check, are those marked `verify`: `[web search — verify]` for web results and `[model knowledge — verify]` for authority recalled from training data. Authority retrieved through a legal research connector is labelled `[Westlaw]`, `[statute / regulator site]`, or with the MCP tool's name, while `[user provided]` marks citations from the counterparty's draft or house files. These labels must stay intact and may not be removed or merged. They come from the source-attribution rule in Anthropic's claude-for-legal `vendor-agreement-review` skill.